**Q: I'd like to add timing logs around every Claude API request in the Python bot from Anthropic's customer support agent guide. How many places need editing?**

A: One. `ChatBot.generate_message(messages, max_tokens)` is the only method that calls the API, and both the first request and the follow-up after a tool result go through it:

```python
def generate_message(self, messages, max_tokens):
    try:
        response = self.anthropic.messages.create(
            model=MODEL,
            system=IDENTITY,
            max_tokens=max_tokens,
            messages=messages,
            tools=TOOLS,
        )
        return response
    except Exception as e:
        return {"error": str(e)}
```

`MODEL` (set to `"claude-opus-5-6"`), `IDENTITY` and `TOOLS` come from `config.py`, while the caller supplies the messages and the token limit. Mind the `except` branch when you add logging: any exception is caught here and handed back as `{"error": str(e)}`, so callers receive a dictionary and never see the exception itself.